`tech-debt`, `testing-strategy` and `documentation` are skills in Anthropic's knowledge-work engineering plugin, meaning domain knowledge that Claude uses automatically when relevant. `tech-debt` identifies, categorizes and prioritizes technical debt and builds a remediation plan. `testing-strategy` designs unit, integration and e2e (end-to-end) coverage and creates test plans. `documentation` writes and maintains READMEs, API docs, runbooks and onboarding guides.